The `ANTHROPIC_BASE_URL` environment variable can name a proxy or gateway, and in a shell doing Anthropic Admin API work that intermediary would be handed the `org:admin` OAuth token. Clearing the variable ahead of the token export prevents this.

```bash
unset ANTHROPIC_BASE_URL
export ANTHROPIC_AUTH_TOKEN=$(ant auth print-credentials --profile admin --access-token)
```

There is a consequence to undo afterwards. As long as the variable stays unset, calls from this shell bypass the proxy or gateway, so the admin session ends by setting it again (if it had a value) or by closing the shell.